Summing Claude cost rows understates the outlay of an organization that holds a Priority Tier commitment. The beta `/v1/organizations/analytics/cost` endpoint attaches no token cost to requests under the commitment, and the fee paid for the commitment is absent from the analytics data. The legacy `GET /v1/organizations/cost_report` omits Priority Tier costs as well. The volume of this traffic can still be measured: `/v1/organizations/analytics/usage` lists it under `service_tier: "priority"`.